A conversation in the unified Claude experience that moves on to a session in the cloud is not split into separate records for Claude Enterprise reviewers; the Compliance API's chat endpoints treat it as a single chat. Some items are documented as not returned in chat messages. What Claude did in the session shows up in each message's `content`. The tool called and its arguments appear as `name` and `input` in a `tool_use` block. The output, which may include connector text kept in a file, appears in a `tool_result` block matched by `tool_use_id`.